Why would a Claude feature fall outside zero data retention (ZDR)? One case comes from timing. When answers are produced later than the call that asked for them, the prompts must wait on a server, and the finished responses must stay there until the job completes and the developer retrieves them. A retention period of 29 days applies as well. These two properties, mandatory asynchronous storage and 29-day retention, are the reasons that batch processing through the Message Batches API is not eligible for ZDR.